**How to Map a Science Lesson into `lesson.json`**

The `k12-lesson-plan-creation` skill in Anthropic's anthropics/k12-teacher-skills repository instructs Claude, at Step 5 (Output) of its SKILL.md, to map science content into a material-source JSON file named `lesson.json`. Every path writes this mapping into the file at step 5a. Otherwise the mapping determines the content and which page carries it, and it never determines layout. The main fields are filled as follows.

1. Set `shared.subject` to `"Science"`.
2. Copy the Performance Expectation, meaning the standard the lesson addresses, verbatim into `shared.standard_code` and `shared.standard_text`.
3. Store the anchoring phenomenon in `shared.anchor_task`. Its `teacher` field says how to present the phenomenon without explaining it, and its `student` field says what students observe or do.
4. Give every investigation or explanation task its own key, from `shared.t1` up to `shared.tN`. A task carries a facilitation script for the teacher, the task text as students read it, and optionally a `stimulus` list of data-table or diagram blocks that both pages show.
5. Fill `shared.vocabulary`, `shared.misconceptions` and `shared.look_fors` according to the schema in `references/lesson-json.md`.

The two object shapes from steps 3 and 4 are written this way, with `?` marking an optional field:

```
shared.anchor_task:
  {teacher: <how to present it without explaining it>, student: <what students observe/do>}

shared.t1..tN:
  {teacher: <facilitation script>, student: <the task as students read it>,
   stimulus?: [data table or diagram blocks both pages show]}
```